The Voltn connector, which gives Claude access to files on the European file sharing platform Voltn, makes a specific claim about its credential. Under the heading "Security by design", its Claude marketplace listing says the Voltn access token stays on the server and is never exposed to the AI.